**`GetCommandAndArguments` in the C# MCP client**

`GetCommandAndArguments` is the helper at the end of `Program.cs` in the C# example client for the Model Context Protocol (MCP). It takes a single command-line argument and picks the command that launches the server: `python` for `.py`, `node` for `.js`, and `dotnet run --project <script> --no-build` for an existing directory or `.csproj` file. Anything else throws a `NotSupportedException`.

```csharp
static (string command, string[] arguments) GetCommandAndArguments(string[] args)
{
    return args switch
    {
        [var script] when script.EndsWith(".py") => ("python", args),
        [var script] when script.EndsWith(".js") => ("node", args),
        [var script] when Directory.Exists(script) || (File.Exists(script) && script.EndsWith(".csproj")) => ("dotnet", ["run", "--project", script, "--no-build"]),
        _ => throw new NotSupportedException("An unsupported server script was provided. Supported scripts are .py, .js, or .csproj")
    };
}
```